`status.reason.type` appears in a closed Safety Case file in Enterprise Frontier Safeguards (beta). A Safety Case is Anthropic's request that your team investigate a set of messages, and its file lives in your Case bucket. When `status.type` is `closed` and `status.reason.type` has the value `responded`, you have confirmation that Anthropic received the response that your team submitted for that Safety Case.